`subagents.enabled.predefined_agents` and `workflows.enabled.predefined_agents` are two separate lists under `multiagent.multiagent_20261001` in the `anthropic_beta_agent` resource of the Anthropic Terraform provider. The first holds agents that a Claude Managed Agents agent can spawn as session threads, and the second holds agents that a workflow run's plan can use. An agent in one list is not added to the other. Below, `researcher`, another `anthropic_beta_agent` resource, is in the `subagents` list only.

```terraform
multiagent = {
  multiagent_20261001 = {
    subagents = {
      enabled = {
        predefined_agents = [{ agent = { id = anthropic_beta_agent.researcher.id } }]
      }
    }
    workflows = { enabled = {} }
  }
}
```